py-spiffe (Python) and go-spiffe (Go) are mature SPIFFE Workload API client libraries. They matter for Claude API authentication because an Anthropic SDK token provider, which fetches the workload's JWT-SVID identity token directly from the Workload API, needs such a library in the application's language. With a provider in place, the workload can run without the spiffe-helper sidecar. Java is the exception: the Anthropic Java SDK takes no token provider, so Java workloads read the JWT-SVID from a file.